Interrupting a Claude Managed Agents session on Amazon Bedrock does not by itself try to start a sandbox, provided the request carries nothing but `user.interrupt` events. Once the request holds any other event, it attempts to start the session's sandbox when none is running. This behavior belongs to the Send Events operation, `POST /anthropic/v1/sessions/{session_id}/events`.